**Session budgets in Claude Managed Agents**

A session budget puts a hard dollar cap on a session in Claude Managed Agents. The budget's amount is given in cents, so `"500"` means $5, not $500. Among the cost levers on Claude Platform, session budgets sit with the tradeoffs, the group that exchanges cost for intelligence, alongside output caps, effort, and model choice. The cap applies to a Managed Agents session; a workspace spend limit is the backstop for both free wins and tradeoffs.